A private tutor assumes that lessons and study help must be among the leading uses of AI agents. Her brother, an executive assistant, bets on personal errands and meeting notes. They want figures to settle it.

Neither guess ranked near the top in Anthropic's May 2026 sample of Claude Cowork sessions, reported in "How people are using Claude Cowork." Anthropic sorted sessions into 20 categories of work, and every category outside the top eight made up less than 4% of the data set. Among those smaller ones, personal assistance accounted for 3.8%, education for 2.4% and meeting intelligence for 1.8%. For scale, the eighth-ranked category, sales and revenue operations, stood at 4%, and the largest, business process and operations, reached 33.4%. All of these figures are shares of the sessions Anthropic sampled from May 11 to 31, 2026, among external organizations.